**Q: Odd XML-looking tags are leaking into the replies my users see. It's Claude Sonnet 5.5 with `between_tools`. Where should I look first?**

Start with your prompts, and search for any line that forbids thinking, such as "skip the reasoning" or "never think before replying." When Claude Sonnet 5.5 runs with `thinking: {"type": "between_tools"}`, instructions telling it not to think raise the chance that it writes internal XML tags into its visible output. Delete every instruction of that kind.

You don't need such a line anyway. `between_tools` is the lowest thinking setting on Claude Sonnet 5.5 and already runs the model without up-front thinking, at `high` effort or below, so the request parameter handles what the instruction was meant to do.